**Removing a card from a Claude subscription**

Card removal is not a separate option for Claude Pro, Max, and Ultra subscriptions purchased on the web. Updating to a new card in Settings > Billing replaces the old one for billing purposes, and the billing page shows only the current default card. A previously used card is no longer charged, but it may remain stored with Anthropic's payment processor. Having a previous card fully removed from the account requires contacting the support team.